**Troubleshooting entry: Claude errors fixed in account or workspace settings**

Some failures come from how an account is configured and not from a malformed request body. Match the message to its entry.

**"Outbound web identity federation is disabled for your account"**

*Where:* Claude Platform on AWS, on every request.
*Fix:* Run the following command. It is needed once for each AWS account.

```bash
aws iam enable-outbound-web-identity-federation
```

**"In order to access this model, your organization or workspace must have data retention enabled."**

*Where:* The Claude API, as a 400 `invalid_request_error`.
*Cause:* The model is one of those that require 30-day data retention, and your legacy zero data retention (Legacy ZDR) arrangement doesn't extend to it.
*Fix with retention:* Send the request from a workspace where 30-day retention is enabled. All of that workspace's requests are covered by the setting, whichever model they call.
*Fix without retention:* Move to a model that has no such requirement, for example Claude Opus 5.5. An organization that qualifies can use Enterprise Frontier Safeguards. For Claude Opus 5.6, check whether eligibility under Legacy ZDR is possible for your organization.

**404 `not_found_error` from a Claude Mythos model**

*Cause:* For Claude Mythos models, the retention requirement surfaces as a 404 in place of the 400. Missing access to the model can produce a 404 as well.
*Fix:* Get confirmation of your access from your account team before enabling retention, so that you don't change a workspace-wide setting for the wrong reason.